**Division of labor: what the Claude API handles and what your code owes it**

An agent that uses thinking and tools on the Claude API depends on several behaviors that need no code and on one duty that only the client can perform.

**Handled by the API**

*Context awareness tags.* Claude Sonnet 4.5 and Claude Haiku 4.5 are told their remaining context window through tags that the API inserts, for example:

```xml
<system_warning>Token usage: 35000/200000; 165000 remaining</system_warning>
```

There is no switch to flip, you never author these tags, and every other model goes without them.

*Interleaved thinking under adaptive thinking.* Interleaved thinking lets Claude reason between tool calls, including once a tool result has come back. A request that uses adaptive thinking receives it automatically. With manual extended thinking, availability differs from model to model, so confirm it for yours.

*Removing spent thinking.* Some models strip previous thinking blocks: Opus models before Claude Opus 4.5, Sonnet models before Claude Sonnet 4.6, and Haiku models through Claude Haiku 4.5. On these, the thinking from a tool cycle stays in the input while the tool result is delivered. At the next `user` turn the API drops it, even if your history still contains it, and it no longer uses context window space.

*Verifying thinking.* The API relies on cryptographic signatures to confirm that a thinking block is authentic.

**Owed by your code**

When you post a `tool_result`, resend every block from the earlier turn. That includes the thinking block that accompanied the tool request: whole, unedited and still carrying its signature. A model that strips thinking later does not excuse leaving the block out at this step.